**`order` on Get Skill Usage**

`order` sets the sort direction, `asc` or `desc`, on the Claude API's Get Skill Usage endpoint (Claude Enterprise plan, `read:analytics` scope). It applies to the field named in `order_by`, or to the default sort field when `order_by` is omitted. The default is `asc` for the endpoint's sort column and `desc` when `order_by` names a metric, which gives a top-N ranking. Sending `order` without `order_by` returns 400 if the request has `group_by[]` or a filter on `product`, `rbac_group_id` or `user_id`.

```http
GET /v1/organizations/analytics/skills?date=2026-03-02&order=desc
```